IG Group's results with Claude, as listed in Anthropic's case study on the online trading company, cover five measures. Productivity rose 100% in certain cases. Analysts saved 70 hours weekly through AI-assisted analytics and query handling. The AI investment paid back in less than 3 months. Speed-to-market improved by triple digits, and outsourcing costs fell significantly. The 100% productivity figure applies to certain cases and not to the whole organization.